**Q: Our company has several hundred repos. Is there a ceiling on how many can use PR Steward, or can we enable it across the board?**

There is a ceiling. A Claude organization can turn on PR Steward in up to 256 repositories, so with more than that you need to choose which ones get it. PR Steward is the feature that pushes commits to pull requests to address review feedback and attempts to fix failing checks and resolve merge conflicts. It is turned on per repository from **Organization settings > Claude Ship**. For each repository within the 256, require reviews with branch rules first, then add the repository, turn on PR Steward for it, and test it.